**How does a company get into the Cyber Verification Program, or get a model that isn't generally available?**

You apply through Anthropic's Verification Portal. Anthropic offers several verification programs, including the Cyber Verification Program (CVP) and access to models that might not be generally available. The Verification Portal shows which programs are available to your organization, and you submit the application there.

Approval is a separate step. Once you have applied and been approved, Anthropic issues a "program" or "grant" to your organization. On a Claude Enterprise plan, an Owner or Primary Owner then gives people access through a custom role.